**Checking once a minute until an evaluation batch finishes**

After submitting test cases to Claude as a Message Batch, a Python program gets no answers right away, because processing is asynchronous. It can ask for the batch's state, wait a while, and ask again, stopping when `processing_status` is `"ended"`. A 60-second wait is one workable interval. This technique is called polling, and each check is a call to the Anthropic SDK method `client.messages.batches.retrieve`:

```python
import time
import anthropic

client = anthropic.Anthropic()
MESSAGE_BATCH_ID = "msgbatch_01HkcTjaV5uDC8jWR4ZsDV8d"

while True:
    batch = client.messages.batches.retrieve(MESSAGE_BATCH_ID)
    if batch.processing_status == "ended":
        break
    time.sleep(60)

print("Results are ready")
```